**The five Claude model lines in the Models API**

Five strings identify Claude model lines in the Claude Models API: `"haiku"`, `"sonnet"`, `"opus"`, `"fable"` and `"mythos"`. Additional lines may arrive as new values, so a client should not assume that these five will stay the complete list. The type that takes one of these values is called `ModelLine`.

```
ModelLine = "haiku" or "sonnet" or "opus" or "fable" or "mythos"
```